The MCP tunnel architecture on Claude Platform (research preview) provides three strong security defaults: outbound-only connectivity, end-to-end encryption and IP validation. These defaults are only part of the picture. How secure the tunnel stack, meaning the tunnel components an operator deploys, ends up being also depends on how that operator configures it and runs it day to day.